**Will every message trigger a tool?**

*If I attach tools to my `claude-opus-5-6` chatbot, will it start calling them for "thanks!" and for basic arithmetic facts? That would be annoying.*

Attaching tools doesn't oblige Claude to use them. With the Messages API default, `tool_choice` of `{"type": "auto"}`, Claude responds directly in three kinds of cases: stable knowledge, creative tasks, and conversational turns. A "thanks!" is conversational, a settled fact is stable knowledge, and a request for a short story is creative.

Calls are made when the request maps to a tool's described capability and the answer isn't already in context. If you add server tools, the ones Anthropic runs such as web search or code execution, check each individually, because every server tool has its own trigger boundary.